# The token exchange behind WorkloadIdentityCredentials

In Workload Identity Federation (WIF), an AWS workload proves its identity to the Claude API in two moves. It first obtains a signed token from AWS STS, then presents that token to Anthropic. Doing both by hand, from inside the workload, shows every value involved:

```bash
JWT=$(aws sts get-web-identity-token \
  --region us-east-1 \
  --audience "https://api.anthropic.com" \
  --signing-algorithm RS256 \
  --duration-seconds 300 \
  --query WebIdentityToken --output text)

curl -sS https://api.anthropic.com/v1/oauth/token \
  -H "content-type: application/json" \
  -d @- <<JSON
{
  "grant_type": "urn:ietf:params:oauth:grant-type:jwt-bearer",
  "assertion": "$JWT",
  "federation_rule_id": "fdrl_...",
  "organization_id": "00000000-0000-0000-0000-000000000000",
  "service_account_id": "svac_...",
  "workspace_id": "wrkspc_..."
}
JSON
```

The Anthropic Python SDK takes the four IDs under the same names. The token itself is supplied by a function that calls STS and returns a `str`, here called `get_sts_web_identity_token`:

```python
import anthropic
from anthropic import WorkloadIdentityCredentials

client = anthropic.Anthropic(
    credentials=WorkloadIdentityCredentials(
        identity_token_provider=get_sts_web_identity_token,
        federation_rule_id="fdrl_...",
        organization_id="00000000-0000-0000-0000-000000000000",
        service_account_id="svac_...",
        workspace_id="wrkspc_...",
    ),
)
```

The shell version fetches one token. The SDK holds the function, so every refresh triggers a new STS call.

A refused exchange gives the caller little to work with: status `401`, type `authentication_error`, message `Authentication failed`. The actual deny reason is recorded in the Claude Console, on the authentication history page at `https://platform.claude.com/keys/workload-identity?tab=history`. Among AWS-side causes, the most frequent is a mismatch on `iss`, the token's issuer claim. The STS issuer URL of the AWS account and the `issuer_url` registered with Anthropic have to be exactly equal.